Adding token authentication for one host did not change how the agent behaves on the others in the Claude Cookbook recipe "Hosting your agent". The Docker and Kubernetes deployments of the Python Claude Agent SDK agent work as before, while the Modal deployment requires a bearer token on its public URL. The difference comes down to one environment variable: with `AGENT_AUTH_TOKEN` set, `server.py` demands the token, and with the variable absent, `server.py` performs no such check.